New contributors to an open-source allotment-planning site keep asking the maintainer how to let the PHP code reach Claude. One has an API key, another has an auth token, and a third already uses Anthropic's command-line tool.

All three can run the same code. In the Anthropic PHP SDK, the argument-free constructor resolves credentials from the environment:

```php
use Anthropic\Client;

$client = new Client();
```

It can draw on three sources:

- the `ANTHROPIC_API_KEY` environment variable
- the `ANTHROPIC_AUTH_TOKEN` environment variable
- a profile from `ant auth login`, a command of the `ant` CLI

The first contributor sets `ANTHROPIC_API_KEY`, the second sets `ANTHROPIC_AUTH_TOKEN`, and the third relies on the login profile. This default form is preferred for local development and keeps keys out of the code. The resulting client then makes the site's Claude Managed Agents calls through `$client->beta`.